**Blocking artifact app features on a Mac or Windows computer**

To block installed Claude artifact apps (beta) on a computer, or just their app permissions and full access, or only full access, an admin has a separate switch for each scope in device policy (MDM). The off value is DWORD `0` on Windows and `false` on macOS, and these keys have no way to enable a feature. Expect the block to apply within about five minutes; reversing it takes effect only after Claude Desktop is restarted.